**Naming a profile or presenting a token**

To bill a linked customer for a Claude API call, a back end in the Linked billing beta has two choices. It can call as the operator service account with that account's credential and identify the customer by user profile. Or it can send a credential that is treated as the operator, is confined to billing one customer, and executes in the default workspace that the app has in your organization. That second credential is the customer's own OAuth access token.